**Q: A colleague mentioned a rename trick for updating a Claude tool mid-conversation without breaking thinking. How does it go, and is it worth it?**

It uses the `mid-conversation-tool-changes-2026-07-01` beta and is strictly append-only, which preserved thinking needs on models such as Claude Sonnet 5.5, where changing anything already sent invalidates later `thinking` blocks. To revise a tool called `get_quote`:

1. Declare the revised tool under a new name, such as `get_quote_v2`, with `defer_loading: true`.
2. Announce it with `tool_addition`.
3. Withdraw `get_quote` with `tool_removal`.

It isn't the recommended route. Where the `inline-tools-2026-09-15` beta is unavailable, freezing the tool's text for the conversation's life and replaying it is simpler and preferred. Where that beta is available, send the changed definition by value.